A spreadsheet of Okta app IDs is how a transit agency's developer tracks which services may draft delay notices with Claude. He would rather identify those services by a label of his own than by their generated IDs.

Workload Identity Federation (WIF) allows this. In WIF, a workload exchanges an Okta JWT for a short-lived Claude API access token, and an Anthropic federation rule matches on the token's claims. The basic approach matches `sub`, which Okta sets to the service app's Client ID. Matching on something else takes two steps:

1. In Okta, add a custom claim to the access token in the authorization server's **Claims** tab.
2. In the Anthropic federation rule, match that claim with the `claims` map or with a Common Expression Language (CEL) `condition`.

Custom claims are optional. A setup that matches on the Client ID does not need them.